**How Claude Code stopped cutting off long command and tool output**

Before January 9, 2026, a large result from a bash command or a tool was truncated in Claude Code, which left Claude without part of the content. Version 2.1.2 gave Claude access to the whole output by way of file references. It did so by persisting large bash command outputs and large tool outputs to disk.